**Limits of the GitHub CLI sign-in for Claude Desktop**

Signing in through GitHub CLI, available in Claude Desktop 20.10192.0 or later on third-party inference, has three drawbacks. Claude inherits everything that the user's CLI sign-in can reach, restricted only by `toolsets`, `readOnly` and `toolPolicy` in the connector entry. GitHub also sees Claude's traffic as GitHub CLI requests, so it can't be approved or audited on its own. Finally, the CLI cannot sign in when a GitHub Enterprise Server address has a port. An admin facing any of these should register a GitHub OAuth app for the local GitHub connector and use its client ID.